A sales director leaves client calls unsure of the mood and of who promised what. He asks his engineering lead to sketch a system that listens to Zoom meetings as they happen and reports back.

Scenario 3 of the Zoom plugin's Meeting SDK Linux guide describes such a system, called the AI Meeting Assistant. The plugin is partner-built and lives in the anthropics/knowledge-work-plugins repository. The scenario's goal is real-time meeting analysis with AI, covering sentiment, action items and summaries.

The architecture is a chain of four stages. A real-time audio stream feeds transcription, for which the guide names AssemblyAI; speaker diarization, which separates who said what, branches from this stage. The transcript passes to AI analysis, labeled Anthropic, which includes sentiment analysis. The last stage identifies actions and leads to a generated summary. For the director, sentiment analysis addresses the mood and the identified actions cover the promises.